The progress bar in a meeting-minutes app sits at zero for a long stretch, then jumps to full. Claude hands the finished minutes to a `save_minutes` function, and the TypeScript developer drives the bar by counting incoming pieces of that function's arguments.

Those pieces are `input_json_delta` events. When a tool in a streamed Claude API request lacks `eager_input_streaming: true`, the API buffers each of the tool's input parameters, and the events come through together in one burst at the end. The bar has nothing to count until then.

Setting the flag on the tool makes the input stream as it is generated. With `@anthropic-ai/sdk` 0.136.0 or later it is an option of `betaZodTool`:

```typescript
const saveMinutes = betaZodTool({
  name: "save_minutes",
  description: "Store the meeting minutes",
  inputSchema: z.object({ minutes: z.string() }),
  run: async ({ minutes }) => `Saved ${minutes.length} characters`,
  eager_input_streaming: true,
});
```

Earlier releases use `{ ...betaZodTool({...}), eager_input_streaming: true }`.